**`Authorization` and `x-api-key` on Claude Code requests**

`Authorization` and `x-api-key` are the request headers in which Claude Code sends the developer's gateway credential. The credential appears in one of them or in both, and the credential variable the developer set decides which. `Authorization` holds a different value in two situations. With company sign-in, it carries the token from that sign-in. With a claude.ai login, and neither a gateway credential nor company sign-in in place, it carries the token of the claude.ai login.